The three-part finding is the useful form for each item raised in an eval health audit, the soundness check on a test suite that compares Claude models, prompts or configurations. It states what was observed, explains why that might matter, and proposes one concrete change. For example: the train cases were picked from the lowest baseline scores; such cases can improve on re-run by chance alone; consider re-drawing the split at random. The eval's owner decides whether to make the change.